The block type is the thing to inspect when one Claude API request enables both JSON outputs (`output_config.format`) and strict tool use (`strict: true` on a tool). A supported model such as `claude-opus-5-6` might call the tool first, which arrives as a `tool_use` block, or respond with the JSON, which arrives as a `text` block. Parsing code should check each block's type and not presume either outcome.